**Q: In Clinical Trial Forecast's parameter metadata, how do I tell which inputs matter most and where their values came from?**

Three fields of `parameter_metadata.json`, as specified by the skill's `sim_finalize.md` prompt (anthropics/life-sciences), answer that. `is_key` is true for the 8-15 parameters that move PTS, the simulation's probability of success, the most or that embody the main judgement calls. `evidence` is a list of 1-6 `{source, finding, citation}` objects taken from the `basis`/`sources` of `params.json`, with citation strings copied exactly as they appear there. `sensitivity` gives PTS with the parameter at its 10th and 90th percentile, read from the tornado in `results.json` where available; otherwise it is null.